Two tickets reach Dmitri at the help desk of a freight company on the same afternoon. One dispatcher can't find the new routing add-on in Claude Desktop on 3P at all. Another has the add-on, but its shipment lookup tools never show up. Dmitri's first instinct is to compare folders between machines file by file.

There is a quicker place to look. The add-on is a plugin deployed through the organization plugins directory (`org-plugins/`), the system-wide folder that Claude Desktop loads plugins from, and its tools come from an MCP server listed in the plugin's `.mcp.json` file. When a plugin from that directory is missing, or a server in its `.mcp.json` is missing, the **MCP servers** section of the Claude Desktop diagnostic report says why. Dmitri reads that section of the report for each dispatcher's device, and it covers both tickets.